An identity engineer at a shipping broker has registered a desktop app at the company's identity provider. She now has to tell Claude Desktop on 3P how to sign users in before it fetches their settings from the bootstrap server.

The key is `bootstrapOidc` (since version 1.10628.0), set in an MDM profile as one JSON string or in the local configuration file. `clientId` is required: the OAuth client ID of the desktop app registration, a public client using PKCE. For endpoints she has two choices, an HTTPS `issuer` with OIDC discovery, or the pair `authorizationUrl` and `tokenUrl`, used when no issuer is set. She picks the pair:

```json
{
  "clientId": "broker-desktop",
  "authorizationUrl": "https://idp.example.com/authorize",
  "tokenUrl": "https://idp.example.com/token",
  "scopes": "openid bootstrap.read"
}
```

`scopes` is space-separated, and the token's audience must match what the bootstrap server validates.